**What's a "proxy profile"? I see it in Claude Tag's Activity Feed event names, but we never configured anything called that.**

It's the feed's word for a Claude Tag Bundle. Event names use three terms of their own:

- **Agent:** a Slack channel or a Slack workspace.
- **Proxy profile:** a Bundle.
- **Proxy rule:** either a domain entry, or the hosts and paths that get a Bundle credential.

Read that way, `ccr_agent_deleted` means a channel or workspace was removed, and `ccr_agent_proxy_profile_unbound` means a Bundle was detached. Because "proxy rule" has two meanings, `ccr_agent_proxy_rule_deleted` can report the deletion of a domain entry or of a credential. These names apply to changes made in claude.ai and through the Claude Tag API, which is in beta for Claude Enterprise organizations only.